**First week with the Python SDK. I created a Managed Agents session a while ago, and I want to print how each outcome was graded. What do I call?**

Retrieve the session again and loop over its `outcome_evaluations`. For Claude Managed Agents (beta) in the Python SDK:

```python
session = client.beta.sessions.retrieve(session.id)
for ev in session.outcome_evaluations:
    print(f"{ev.outcome_id}: {ev.result}")  # outc_01a...: satisfied
```

Each entry exposes `ev.outcome_id`, which identifies the outcome, and `ev.result`, the grader's verdict. No streaming connection is involved, so you poll by repeating the `retrieve` call. The SDK sets the `managed-agents-2026-04-01` beta header automatically on all `client.beta.sessions.*` calls, which means this snippet needs no extra header. The alternative is to watch the event stream for `span.outcome_evaluation_end`.